**My editor started underlining a few Claude SDK calls after a small version bump, though the program behaves the same. Did Anthropic mislabel the release?**

Probably not. The Anthropic Python SDK's versioning policy allows this. The `anthropic` package generally follows SemVer (semantic versioning), but a change that affects only static types, without breaking runtime behavior, may ship in a minor version even though it is backward-incompatible. Static types are the annotations that editors and type checkers read. That fits what you describe: the tooling complains while the running code does what it did before. The condition matters, since this exception covers only changes that leave runtime behavior intact. Two other exceptions exist for minor versions: undocumented internals, and changes not expected to impact the vast majority of users in practice.